Choosing how to check the beta Access Transparency transparency log depends on the question you want answered. For recurring assurance covering the signed checkpoint, the append-only history and recent Activity Feed events, schedule `axt-verify run` once a day or more often; every hour is a reasonable choice. To test only the checkpoint and the append-only property, use `axt-verify checkpoint`. For a set of events already saved, such as an auditor's sample, use `axt-verify events FILE`, which leaves your state file alone and never reads the feed.